**I already pass the code execution tool to Claude. Doesn't that give it the Excel skill automatically?**

No, the tool is only half of the setup. An Agent Skill is a package of instructions and files for one kind of task, and on the Claude Messages API two parameters enable it together. `container` holds a `skills` list that selects which skills are available inside the execution container. `tools` holds the code execution tool, because skills execute via code execution in that container. Add the missing half, shown here as Python arguments to `client.messages.create(...)`:

```python
container={"skills": [{"type": "anthropic", "skill_id": "xlsx", "version": "latest"}]},
tools=[{"type": "code_execution_20260521", "name": "code_execution"}],
```

Both parameters are required on each request, so keep them in every call that should have the skill. No beta header is involved.